A special education teacher notices that the third question on her group's reading handout has no hint above it, although the first two do, and she suspects a printing error. The gap is deliberate under rule R7 of the `k12-lesson-differentiation` skill in anthropics/k12-teacher-skills. On its ELA worksheets, per-task scaffold blocks appear only on the Below tier, with at most one block placed directly above a task. The blocks fade as the tasks proceed. Task 1's block may combine a primary and a secondary scaffold if they are genuinely different modes. Task 2 gets one lighter scaffold. Task 3 and later tasks get none, and the skill calls that absence "intentional and silent", so the worksheet does not comment on it. The vocabulary glossary and sentence frames are separate features and remain on all three tiers' worksheets.